**Reading text from the Go tool runner's final message**

*Q: After `RunToCompletion` I planned to switch on `anthropic.TextBlock` to print Claude's reply. Is that the right case?*

It's the wrong type for this message. The beta tool runner in the Anthropic Go SDK returns a `*BetaMessage`, whose content is `[]BetaContentBlockUnion`, so you need the Beta-namespace type `anthropic.BetaTextBlock` and not `TextBlock`.

Range over `message.Content`, call `AsAny()` on each block, and narrow it with a type switch:

```go
message, err := runner.RunToCompletion(context.Background())
if err != nil {
    log.Fatal(err)
}

for _, block := range message.Content {
    switch block := block.AsAny().(type) {
    case anthropic.BetaTextBlock:
        fmt.Println(block.Text)
    }
}
```

Here `runner` comes from `client.Beta.Messages.NewToolRunner`. Inside the case, `block.Text` holds the text.